**We're on Zoom's Video SDK. My understanding is that Realtime Media Streams there doesn't authenticate with OAuth credentials. Can you confirm, and tell me what the app setup looks like?**

That is right: a Video SDK app authenticates with its SDK Key and SDK Secret, not OAuth credentials. The Realtime Media Streams (RTMS) quickstart in the Zoom plugin for Claude gives a short setup. Go to marketplace.zoom.us, click Develop → Build App, and choose Video SDK App. Then add the two session events, `session.rtms_started` and `session.rtms_stopped`.